**Q: Could someone paste working Python that turns on Claude prompt caching and shows the usage afterward?**

This uses automatic caching in the Anthropic Python SDK with Claude Opus 5.6:

```python
import anthropic

client = anthropic.Anthropic()

response = client.messages.create(
    model="claude-opus-5-6",
    max_tokens=1024,
    cache_control={"type": "ephemeral"},
    system="You are a code reviewer who explains each suggestion clearly.",
    messages=[
        {"role": "user", "content": "What makes a function easy to test?"}
    ],
)
print(response.usage.model_dump_json())
```

The argument that enables caching is `cache_control={"type": "ephemeral"}`, passed at the top level next to `model` and `max_tokens`. With it, the Messages API caches all content up to and including the last cacheable block. Later requests that begin with the same prefix reuse the cached content automatically. The final line prints the response's usage data as JSON.